Authorship, distinctiveness, and a creator's relationship with an audience bring considerations to AI collaboration that are particular to creative work. A version of "AI Fluency: Framework & Foundations" adapted for those concerns exists on Claude Academy as "AI Fluency for creative work". Because the adapted course gives the basics only light coverage, completing the foundations course first is the advised route to a deeper understanding.